Word counts per chapter are a case where the keys may not be known in advance. With Claude structured outputs, model that data as an array of `{key, value}` items:

```json
{
  "type": "array",
  "items": {
    "type": "object",
    "properties": {
      "key": {"type": "string"},
      "value": {"type": "number"}
    },
    "additionalProperties": false
  }
}
```

If the keys are known, list them as properties instead. The shape to avoid is a dictionary field, such as Python's `dict[str, float]` or Zod's `z.record()`. The Python and TypeScript SDKs transmit it as a keyless object, so the result is a silent `{}`.